**`headers` for Claude Code archive downloads**

`headers` sets the HTTP headers Claude Code sends when it downloads a plugin from an `archive` source, which is how you authenticate a download from somewhere like a private registry. The field has two possible locations. One is the marketplace's `url` source, meaning the source the marketplace was registered from, such as an `extraKnownMarketplaces` entry. The other is the plugin's own entry in `marketplace.json`, beside `source`; that location requires Claude Code v2.1.238 or later.